**`amazon-bedrock-*` request body fields**

Body fields whose names match `amazon-bedrock-*`, such as `amazon-bedrock-guardrailConfig`, are rejected by the Claude apps gateway under one condition. When a `/v1/messages` request containing such a field reaches a Bedrock upstream that has `guardrail` set in `gateway.yaml`, the gateway answers 400. The `guardrail` block applies an Amazon Bedrock guardrail to that upstream's inference requests and requires Claude Code v2.1.281 or later on the gateway server.